**Schema-valid JSON with an exit code other than 0 or 2 (Claude Code hooks)**

A JSON object that passes schema validation overrides an exit code like 1 in a Claude Code hook. On an event such as `PreToolUse`, when the hook exits with anything other than 0 or 2 and its stdout holds such an object, Claude Code ignores the exit code, counts the run as a success, and lets the fields alone decide. Hooks whose failure blocks the action, such as those with `onFailure` set to `"block"`, are treated differently: their run counts as a failure.